**A committed setting that does nothing**

Rafael leads a small team and committed a change so that Claude Code would stop asking for approvals in their repository. He put this in the project's `.claude/settings.json`:

```json
{
  "permissions": {
    "defaultMode": "bypassPermissions"
  }
}
```

His teammates still get prompts. The cause is where the value lives. Setting `permissions.defaultMode` to `"auto"` or `"bypassPermissions"` in `.claude/settings.json` or `.claude/settings.local.json` doesn't take effect. When `"bypassPermissions"` is in one of those two files and no other settings file sets `defaultMode`, the session starts in Manual mode, where Claude asks before most edits, commands and network access.

A teammate who wants fewer prompts can pass a flag, such as `claude --permission-mode auto`, which has a classifier model review actions and requires a supported model. The `bypassPermissions` mode is for isolated containers and VMs only.